**Why some members can still add plugins in Claude for Government**

When a member manages to add a plugin or a plugin marketplace even though the Claude for Government administrator never allowed it, check the Claude Desktop version on that device. Releases before 1.37937.0 let members add both. From 1.37937.0 onward, the behavior is governed by two Config page switches that default to off: **Let members add their own plugins** and **Let members add plugin marketplaces**.